`_meta.ui.permissions` is where an MCP App (an interactive interface inside a Claude conversation) requests the camera or the microphone. In Claude on iOS, an app that makes the request can use the device once the user allows it. The exception is a view that Claude allows to embed a site, which can use neither. In Claude on Android, apps have no camera, microphone, or location access.